`compaction`, the request field that triggers on-demand compaction in the Claude API (beta `compact-2026-09-04`), excludes `context_management` from the request it appears in. A request that asks for a summary with `"compaction": {"type": "summarize"}` must therefore go out with no `context_management` field. A client that normally sets `context_management` leaves it off when it sends `compaction`.